Who may change what, and by which route, is settled by one four-way division. Pull requests govern two kinds: skills in `skills/`, where Claude can propose but humans make the change, and the policy file `ONCALL.md`, reserved for humans alone. Scheduled instructions called routines sit in Slack, where any channel member can alter them by speaking up. Memory covers Anthropic-side channel memory and two files, `lessons.md` and `paging-log.md`, that Claude appends to and people prune. Every other document in Anthropic's On-Call Kit defers to this division.